**Q: Why does the renewal-tracker skill fuss over business days? Subtracting the notice period from the term end seems like enough.**

The subtraction only gives a calendar date, and the renewal-tracker skill in Anthropic's claude-for-legal repository (commercial-legal plugin) requires the register's cancel-by date to be the last business day on which notice is effective. The skill states that a calendar date falling on a weekend "is the single most common way a renewal deadline gets missed." Its example is a report that prints `cancel_by: 2026-11-01`, a Sunday, with no weekday and no warning, which it calls a silently wrong effective deadline. According to the skill, the renewal register should catch this once, at ingest, when the contract is first added, and not later.